An agent that should start every evening at 8:00 PM New York time needs no schedule edit when the clocks switch between EST and EDT. In Claude Managed Agents, which is in beta, a scheduled deployment with `"0 20 * * *"` as its cron expression and `America/New_York` as its timezone follows the local clock through both periods. The rule behind this behavior is literal wall-clock matching: the expression is compared against the time shown locally in the configured timezone.